`mean ± sd` and `67% (2/3)` are the two cell formats in the hillclimb eval report of the Claude API skill, and the metric's type selects between them. A float metric shows its mean and standard deviation in the first form. A binary metric, when cases run more than once (`reps > 1`, a rep being one repeated run of a case), shows the rep-level pass rate in the second form, where two of three reps passed.